**Q: I already have a written procedure that I paste into Chat constantly. Do I have to rewrite it by hand to make it a skill in Claude Desktop for Claude for Government?**

No, Claude can do the conversion, provided that your administrators allow you to create skills. A skill is a set of instructions Claude loads for matching tasks, and your procedure can become one from Chat:

1. Give Claude your existing instructions in Chat.
2. Ask for a file named `SKILL.md`.
3. Select **Save plugin** on the file that Claude shows in the conversation. Versions earlier than 19.39161.0 label it **Save skill**.

Windows users have a version requirement: saving or updating a skill this way needs Claude Desktop 4.16336.0 or later.